**Q: How do I force the sandbox on for local Claude Code?**

There are two levels, both set in managed settings, as laid out in Anthropic's enterprise guide to securing coding agents (November 23, 2026). The sandbox isolates each shell command at the operating system level.

The baseline configuration, a starting point that developers can build on, turns the sandbox on for all local sessions with `sandbox.enabled`.

The locked configuration, which developers can't change, adds two prohibitions: Claude Code may not run without the sandbox, and it may not retry a command unsandboxed. The settings for this are `failIfUnavailable` and:

```
allowUnsandboxedCommands: false
```